**Q: Which methods do I actually need to learn for Zoom's React Native meeting package?**

Six methods make up the core APIs of the `@zoom/meetingsdk-react-native` wrapper, according to the `zoom-meeting-sdk-react-native` skill in the partner-built Zoom plugin (anthropics/knowledge-work-plugins):

```
initSDK(config)
isInitialized()
updateMeetingSetting(config)
joinMeeting(config)
startMeeting(config)
cleanup()
```

Four of them take a `config` argument: `initSDK`, `updateMeetingSetting`, `joinMeeting` and `startMeeting`. The other two, `isInitialized` and `cleanup`, are listed with no arguments. The skill notes that `joinMeeting` and `startMeeting` return numeric status/error codes from the native layer, and that the host start flow needs `zoomAccessToken`. For more on these methods, the skill points to its Wrapper API reference at `references/wrapper-api.md`.